Policies first, bucket second, workspace third: keeping Sealed Safety Data in your own Google Cloud Storage bucket under Enterprise Frontier Safeguards (in beta) follows that sequence. You check your Google Cloud organization policies, then create and test the bucket, then put it to use in a workspace. Terraform creates the bucket in both methods. One method connects it in the Claude Console. The other still takes its Terraform file from the Console, but registers the bucket beforehand and activates it afterward with the Admin API.